Double the budget, but give up at a ceiling: that is the rule for handling truncated output in a Java tool loop on the Claude API. Inside `for (BetaMessage message : runner)`, the beta tool runner's current limit is checked against a ceiling such as 8192. At or above it, the code breaks and keeps the cut-off response. Below it, `Math.min` computes the new limit for `runner.setNextParams(...)`. Restricting the change to turns whose stop reason is `BetaStopReason.MAX_TOKENS` keeps the loop converging, since completed turns fall through untouched.

```java
if (BetaStopReason.MAX_TOKENS.equals(message.stopReason().orElse(null))) {
    long current = runner.params().maxTokens();
    if (current >= ceiling) {
        IO.println("Hit ceiling (" + ceiling + "), accepting truncated response.");
        break;
    }
    long doubled = Math.min(current * 2, ceiling);
    runner.setNextParams(runner.params().toBuilder().maxTokens(doubled).build());
}
```